Marta runs a small online shop for bicycle parts and answers the same three emails all day: customers want their contact details checked, an order's status, or an order stopped. She would like a chat assistant that handles these requests.

The Claude Cookbook recipe "Creating a customer service agent with client-side tools" (published April 3, 2024) builds this kind of chatbot with the Claude API and the Python SDK. Client-side tools are functions described to Claude but run by her own code. The recipe defines three: `get_customer_info` looks up a customer, `get_order_details` retrieves an order, and `cancel_order` cancels one. The list goes into each request:

```python
import anthropic

client = anthropic.Client()
MODEL_NAME = "claude-opus-5-5"
response = client.messages.create(
    model=MODEL_NAME, max_tokens=4096, tools=tools, messages=messages
)
```

Here `tools` holds the three definitions and `messages` holds the conversation. The recipe's customer and order data is simulated.